# The `claude://` URL Scheme in Claude Desktop

A deep link is a URL that opens an application at a particular place inside it. Claude Desktop on macOS, Windows, and Linux answers to links that begin with `claude://`, in much the same way that a web browser answers to links beginning with `https://`. A website, a script, or another app can use such a link to bring up Claude Desktop and land the user directly in a chat, a Cowork session, or a Code session.

## What happens when a link opens

The operating system receives the `claude://` URL first and passes it along to Claude Desktop. When the app is closed, macOS, Windows, and Linux start it before the handoff. Claude Desktop then inspects two parts of the URL, the path and the query parameters, and uses them to decide where to navigate.

## The simplest link: a new chat

The path `claude.ai/new` starts a fresh conversation:

```
claude://claude.ai/new
claude://claude.ai/new?q=Summarize%20this%20week%27s%20release%20notes
```

The first form opens a new chat with nothing filled in. The second adds the optional `q` parameter, whose text is placed in the prompt field so that the user can look it over and send it.

## Rules for parameter values

Every parameter value in a Claude Desktop deep link has to be URL-encoded, meaning that special characters are written as percent codes. In the second example above, each space appears as `%20` and the apostrophe in "week's" appears as `%27`. A slash in a file path is written `%2F`.

Prompt text also has a length limit. Whatever is passed in `q` is truncated to roughly 14,000 characters, so the end of a longer prompt does not reach the prompt field.